A pushed authorization request that asks for `org:billing_attribution` can't ask for the newer scopes too. In the Claude Platform Linked billing beta, this deprecated scope must be sent alone. Pairing it with `billing:attribution` or with `offline_access` gets the error `invalid_scope`. Both of these scope combinations are refused:

```
org:billing_attribution billing:attribution
org:billing_attribution offline_access
```

To get a customer their own tokens, leave the deprecated scope out and request `billing:attribution offline_access`.